**What the bot may say after success**

A flower-delivery network's chat bot replies "Done: sessions, remembered browsers and phone alerts all cleared" the moment its call to Claude returns. The call is the Admin API member sign-out for Claude Enterprise (`POST /v1/organizations/users/{user_id}/sign_out`, in beta).

A 200 means that the sign-out completed, but it doesn't confirm two of the items in that message:

1. **Remembered browsers.** The request clears the record of browsers on which the person chose to skip Claude's two-step verification, so that the next sign-in there asks for the second step again.
2. **Push notifications.** It removes the registrations that Claude holds for the person's phones, desktop apps, and browsers. This removal runs asynchronously. It usually completes within a minute, and in rare cases takes longer.

The developer rewords the reply to report the sign-out as complete and these two steps as requested but unconfirmed.